# Worked example: enabling Import from claude.ai

An administrator runs Claude Desktop on third-party (3P) and wants staff to use Import from claude.ai. She sets `enabled` to `true` in `claudeAiImport`. Her users sign in to claude.ai with single sign-on.

She starts the firewall request with the eight hosts that the feature needs and annotates those with a specific role:

```
claude.ai
api.anthropic.com
assets-proxy.anthropic.com      # scripts of the sign-in and approval pages
storage.googleapis.com          # export download
hcaptcha.com                    # browser check
*.hcaptcha.com                  # browser check
captcha.claudeusercontent.com   # browser check on claude.ai
challenges.cloudflare.com       # Cloudflare check before a page loads
```

Single sign-on adds three entries. A company whose users sign in without it would skip them:

```
api.workos.com
auth.workos.com
sso.claude.com
```

The firewall team proposes trimming `captcha.claudeusercontent.com`, because the hCaptcha hosts are already open for Claude Console sign-in. She keeps it. Claude Console's pages run the browser check from `hcaptcha.com` and `*.hcaptcha.com`, but on claude.ai the check needs the extra host too. With any host of the check blocked, a user's sign-in or approval can fail with a message that the browser couldn't be verified.

The team then asks how often this traffic will occur. Import contacts these hosts only during one activity: a user signing in to claude.ai and fetching an export in the import wizard. One branch office declines to open the hosts at all. Its users can still import, provided they already have a downloaded export file, because importing from a file uses none of the hosts in either list.